**Incident review (illustrative): a stolen laptop and a Claude Enterprise session that came back**

*Summary.* An engineer's laptop was stolen. The on-call administrator signed the engineer out of Claude Enterprise through the Admin API, yet a new sign-in appeared minutes later.

*What happened.* The administrator looked the member up by email, confirmed that the result was the right person (the match tolerates variants of the same address), and called the sign-out endpoint, which is in beta: `POST /v1/organizations/users/{user_id}/sign_out`. The first attempt returned 503. Resending until it returned 200 was the correct response. The Activity Feed then showed a sign-in after that first request.

*Cause.* The identity provider step was skipped. A person holding a lost device can get back into Claude through the device's identity provider session or the person's mailbox, so signing the person out of the identity provider, or disabling their account there, has to come before the Claude sign-out.

*Recovery.* The administrator disabled the identity provider account, warned the engineer, and sent the sign-out request again after 5 minutes. The warning matters because a repeat request ends any session the member has started in the meantime. A repeat is also called for when the person was signing in to an app such as Claude Code.

*What went well.* A key with `write:members` and `read:members` had been created in advance for the sign-out endpoint. Without it, an owner could have used **Sign out everywhere** on the Members page of claude.ai organization settings, though not on the owner's own account.

*Follow-ups.* The runbook now lists the identity provider first, names the audit log export and the Activity Feed as the places to check for later sign-ins, and notes that the endpoint can answer 400 with `cannot_sign_out_primary_owner`.